**Surely the SDK normalizes camelCase keys?**

*Our style guide says `userId`, `orderId` and so on, so in review I asked a colleague to rename `customID` to `customId` in our Claude message batch code (PHP). He refused. Both are camelCase, so it can't matter, can it?*

Your colleague is right, and the rename would break the request. The Claude PHP SDK accepts two spellings for the ID key of a Message Batches request: `customID` and `custom_id`. The key `customId`, with a lowercase `d`, is sent exactly as you typed it, which means the request goes out with no `custom_id` at all.

```php
['customID' => 'req-1', 'params' => $params]   // works
['custom_id' => 'req-1', 'params' => $params]  // works
['customId' => 'req-1', 'params' => $params]   // request has no custom_id
```

That ID is how you match results to requests later, through `$entry->customID`.